**Q: MCP elicitation results can only hold primitives, right? So I need to join several selections into one string?**

That limit was true before SEP-1330, but the proposal (created 2025-08-11, Final status) extended `ElicitResult`, the response that the client returns to the server. Values in `content` may now be string arrays, so a multi-select answer travels as `string[]` with no joining needed. The TypeScript interface is:

```typescript
export interface ElicitResult extends Result {
  action: "accept" | "decline" | "cancel";
  content?: { [key: string]: string | number | boolean | string[] };
}
```

`string[]` is the new member of that union, `content` is optional, and `action` is one of three values. SEP-1330 does not reflect protocol changes made after finalization, which the current MCP specification and its changelog cover.